**Q: Naming style and branches in the Long-Horizon Coding Agent Demo?**

A: The ONBOARDING.md guide of Anthropic's archived demo sets the conventions by language. Python functions and variables use snake_case, and Python classes use PascalCase. In TypeScript and React, components take PascalCase and functions take camelCase.

The guide lists three kinds of Git branch:

- `agent-runtime` holds the generated app, meaning the code the agent writes.
- `issue-N` branches are alternative per-issue branches.
- `kb/improved-harness` is described as the active branch for the harness, the system that runs the agent.